**We don't use containers. Can I run a few Claude Code self-hosted runners as systemd units on one VM, each with a memory cap?**

The cap is available, but keep it to one runner per host. Set `MemoryMax` on the runner's unit to one session's memory and run it at `--capacity 1`.

Multiple uncontained runners collide on disk: those using the same `--base-dir` on one filesystem share the repositories cloned there. At `--capacity 1` with no `checkout` lifecycle hook, for instance, two runners' sessions on one repository can be working in the same checkout at once. If you want several runners on that VM, give each one a container. Claude Code self-hosted environments are in public beta on Team and Enterprise plans.